**Now or after the echo: timing custom tool execution in Rust (Managed Agents)**

Custom tool code in a Claude Managed Agents (beta) client has two permitted start times and no others. A call that arrives already allowed, as `AgentCustomToolUse` with `evaluated_permission` of `Allow`, runs immediately. A call that arrived with `Ask` and that you approved waits until the server echoes your confirmation, seen as `UserToolConfirmation` with `result` `Allow`. Skip the execution if a result for the call already exists. Otherwise the Rust client delivers the output, a `String`, through `user_custom_tool_result(&call.id, output)`.